**`VectorDB.search`**

`search(query, k=5, similarity_threshold=0.3)` retrieves the stored entries closest to a query in the Python `VectorDB` class of the Claude Cookbook guide "Text to SQL with Claude" (September 23, 2024). It scores the stored embeddings against the query's embedding with `np.dot`, orders the scores from highest to lowest, and drops anything below the threshold. At most `k` results come back, each a dict with `"metadata"` and `"similarity"`. In the excerpt below, `self.query_cache[query]` holds the query's embedding.

```python
similarities = np.dot(self.embeddings, self.query_cache[query])
top_indices = np.argsort(similarities)[::-1]
return [
    {"metadata": self.metadata[i], "similarity": similarities[i]}
    for i in top_indices
    if similarities[i] >= similarity_threshold
][:k]
```